**Q: I ran `/install-github-app` in Claude Code, picked our company repo, and got "Single sign-on authorization needed". I can see the repo fine in my browser. What is it complaining about?**

It's about your GitHub CLI token. Before setup, the `/install-github-app` wizard uses the GitHub CLI (`gh`) to check your access to the repository you chose. When the organization that owns the repository enforces SAML single sign-on and your `gh` token isn't authorized for that organization yet, GitHub refuses the check, and the wizard shows this warning:

```text
Single sign-on authorization needed
<owner>/<repo> belongs to an organization that enforces SAML single sign-on, and your GitHub CLI token isn't authorized for it yet.
```

The wizard lists the steps to authorize the token alongside the warning. After you authorize it for the organization, run `/install-github-app` again.